Analyzing win-loss patterns and competitive signals, researching voice of buyer, and updating content directly through Claude are the tasks that one Claude marketplace listing assigns to PMMs (product marketing managers). The last task goes beyond reading, since the content stored in the connected product is changed from Claude. The listing that claims these abilities is the one for Klue, which offers them through Klue's MCP (Model Context Protocol) connector.